Owen keeps the operations running at his family's landscaping company. His plan for automating lead follow-ups lists which tasks go to AI and what the messages should say, but it has nothing about doing this responsibly, and he isn't sure what headings that part needs.

In the 4D Framework taught in Claude Academy's AI Fluency for Small Businesses course, that part is Diligence. When automating a business process, the course has learners plan for three kinds: Creation Diligence, Deployment Diligence and Transparency Diligence. Owen can add all three to his plan before launch. The lesson "Tying it all together" lists this planning among its learning goals, and it gives practical actions for Diligence: review outputs before they reach customers, be honest about AI's role, and provide a clear path to a human.